Volunteers at an amateur observatory notice that the live transcript of their log-analysis agent occasionally begins mid-thought. The Go program dispatches the request and connects for updates afterwards.

A Claude Managed Agents stream delivers only events that occur after it opens, so it has to be open before the message is sent. With the Anthropic Go SDK the five steps are: open, defer the close, send, loop, check the error.

```go
stream := client.Beta.Sessions.Events.StreamEvents(ctx, session.ID, anthropic.BetaSessionEventStreamParams{})
defer stream.Close()

// params is an anthropic.BetaSessionEventSendParams holding the user message
if _, err := client.Beta.Sessions.Events.Send(ctx, session.ID, params); err != nil {
    panic(err)
}
for stream.Next() {
    // handle stream.Current()
}
if err := stream.Err(); err != nil {
    panic(err)
}
```

Inside the loop, the program exits on a terminated event or on an idle event whose `StopReason.Type` is not `"requires_action"`.